A subagent loses its scripts, and their calls are closed, when the Messages API can't accept content of certain kinds: a URL, a file, a document, or an image. The primary thread handles that failure as a stop instead, and most stops leave scripts open. Both behaviors belong to Claude Managed Agents (beta) sessions with async tools. In each case the failure is reported as a `session.error` event with `retry_status` of type `exhausted`, which is called an `exhausted` error.